**`claudeAiImport.automatic3pImport` in Claude Desktop v2.31226.0**

`claudeAiImport.automatic3pImport`, a Claude Desktop managed setting, was extended in v2.31226.0 (2026-10-08) to bring over more content:

- Cowork artifacts, projects, memory and global instructions
- scheduled tasks from Cowork and Code
- uploaded plugins, unless `userPluginUploadsEnabled` is off
- saved skills, unless `skillCreationEnabled` is off
- the optional plugins a user had on from the organization's plugins directory, or from a marketplace served from its gateway's or bootstrap server's own address

The wider import also applied on computers that had moved under an earlier release.